How resources are turned into a filesystem that a model can use is left to each Model Context Protocol host, along with sandbox behavior and local-disk semantics on the host side. Authorization policy for filesystem operations is likewise excluded from the standardization effort, apart from saying where the MCP authorization specification that already exists applies. What does get standardized is the wire format between client and server. These limits come from the charter of the MCP Filesystems Working Group.